# Exercise: interpret the logs after a Docker Compose tunnel redeploy

You edited `config/` for a Claude Enterprise MCP tunnel and recreated its two containers, the proxy and the tunnel client. Like every Compose command for the tunnel, this one runs in the install's deployment directory unless a step directs otherwise:

```bash
docker compose stop tunnel-client &&
  docker compose up -d --force-recreate mcp-proxy tunnel-client &&
  sleep 5 && docker compose logs mcp-proxy
```

Decide what to do in each case before reading the answers.

1. The proxy log has no `mcp-proxy listening` line.
2. The proxy is listening. `docker compose logs tunnel-client` shows `relay authenticated` and also an `at capacity` line.
3. The proxy is listening, and the tunnel client log never shows `relay authenticated`.
4. The proxy is listening, `relay authenticated` appears, and `at capacity` doesn't.

## Answers

1. Run `docker compose stop tunnel-client` first, so that requests stop reaching this host. Correct the error, then repeat the full command above rather than a fragment of it.
2. The check fails. Passing requires both conditions: `relay authenticated` present and `at capacity` absent. Diagnose it as a tunnel client error.
3. This check fails too, and the cause is likewise a tunnel client error to look up.
4. Both log checks pass. Finish by testing the tunnel with a tool call. The exception is a redeploy performed as one step of another procedure; in that case, return to that procedure's steps.